### Counting user turns as confirmation

"In our pre-async loop, any `user` turn after Claude proposed a refund meant that a human had replied, so we unlocked the refund tool. We're moving to async tools on the Claude Messages API. Does that shortcut survive?"

It doesn't. With async tools, a slow call gets a `status: "running"` result first, and Claude can end its turn before the work finishes. You then send the late result in a new `user` message that may contain nothing else. Your application wrote that message and the user didn't, so it isn't approval for a risky call in Claude's next response. Unlock the refund only when your own records, filled by the approver, show the approval.